Registering a sign-in app is the prerequisite for Sign in with Claude, the Claude Platform beta that logs users in through `auth.claude.com`. Registration yields the app's client ID, which the developer copies from platform.claude.com into the back end's configuration. In Python it can sit in a constant:

```python
# Copy from platform.claude.com after you register your OAuth app.
CLIENT_ID = "clid_01ABcDeFgHiJkLmNoPqRsTuV"
```

The value shown illustrates the format; each app uses its own.